# "Can the SDK already do this?" Answers for Python backend developers

Before writing custom plumbing around the Claude API, check what the Anthropic Python SDK provides.

**I want to store a response in a cache.** Response models serialize themselves. Call `message.to_json()` for a JSON string or `message.to_dict()` for a dictionary.

**I want each Claude API call to appear in our traces.** Register an OpenTelemetry tracer provider in the application. Once one is registered, the SDK emits a span for every request it sends, and the spans can be delivered to an observability platform.

**I want to call a path that has no typed method.** Use the HTTP verbs on the client, such as `client.get` or `client.post`. For example, `response = client.post("/foo", cast_to=httpx2.Response, body={"my_param": True})` followed by `response.json()`, where the path and body are placeholders. Retries and other client options are respected.

**I want to look at headers before the body is consumed.** Choose `.with_streaming_response`, which postpones reading the body until you ask. `.with_raw_response` reads the full body at request time, unless the method streams its result, as with `stream=True`.

**I want that in async code.** With `AsyncAnthropic`, open the response using `async with`. Loop over `.iter_bytes()`, `.iter_text()`, or `.iter_lines()` using `async for`, and await `.read()`, `.text()`, `.json()`, and `.parse()`.

```python
async with client.messages.with_streaming_response.create(
    model="claude-opus-5-6",
    max_tokens=1024,
    messages=[{"role": "user", "content": "Write a haiku about rain."}],
) as response:
    print(response.headers.get("request-id"))
    body = await response.text()
```

**I want Claude's output as events.** That is the SDK's streaming responses feature, which is distinct from streaming the raw HTTP body with `.with_streaming_response`.